Before approving any new tool, the engineering lead at a three-person startup asks one question: what exactly comes in the box? His team runs its applications on Render, and a colleague has proposed adding a plugin from the Claude marketplace to help with that work.

The plugin is called Render, and its listing on claude.com says that it is for deploying, debugging and monitoring applications on Render. The listing names five components:

- skills
- an agent
- slash commands
- a `render.yaml` validation hook, which checks the `render.yaml` file
- the Render MCP server, preconfigured over OAuth

"Preconfigured" means that the Render MCP server arrives already set up in the plugin, with OAuth as the way it connects. To look past the summary, the lead can open https://claude.com/marketplace/plugins/render and follow the "View source" link to the plugin's source.